A developer building a trip-planning assistant logs the raw responses from Claude Sonnet 5.5 while it calls flight and hotel tools. Some of the model's running commentary shows up as ordinary text, and some of it arrives in a different kind of content block. She wonders whether her parser is dropping things at random.

The split follows length. Between tool calls, Claude Sonnet 5.5 writes notes meant for the user, covering what it just found and what it plans to do next. On the Claude API, a note that runs longer than a sentence or two is returned as a progress-update `thinking` block. A shorter remark stays a `text` block. Her parser should therefore read the response by block type and expect commentary in both places: brief remarks in `text`, longer notes in `thinking`.